**Timeline: from worklist item to evaluated variant in the support-desk "as-tool" run**

This sequence covers variant v1 of the "as-tool" example run in anthropics/single-agent-loop-kit, where the support-desk example's `diagnostics` subagent was turned into a tool called `diagnose_device`.

**Selection.** The worklist had this change as item 4. The person directing the session picked it and had it done first, asking for this single change instead of the returns fold.

**Branching.** The work went onto branch `as-tool-diagnostics`, commit 52251d4. Its point of comparison was the `baseline` variant, commit 0610370.

**Testing without a model.** The change added `tests/test_diagnose_device.py`. The file exercises three paths of the tool, namely the two failure paths and the happy path, and none of these tests calls a model.

**Evaluation with a model, 2026-10-09, 13:50 to 14:06 UTC.** The variant ran on claude-opus-5 with this command:

```
python3 evals/run_eval.py --variant v1 --reps 2
```

The run recorded 0 harness errors. Both the baseline and v1 consisted of two repetitions of every task, and the eval then held seventeen tasks, t01 to t17.

**Afterward.** The eval grew to nineteen tasks. Tasks t18 and t19 came out of this run's own check-in, and the example's README says that they have not been run on a real model. The measured results and the findings drawn from them were removed from the write-up and from `plan/PLAN.md`, while the results, traces, `run.json` files and diff stayed as the run left them.